Forms, dialogs, side panels, lists, empty states and toasts in a developer's own web app can be built as React 19 screens with the ONLYOFFICE UI kit, `@onlyoffice/apps-ui-kit`, along with theming and translations. Within ONLYOFFICE Developer Tools, a plugin listed in the Claude marketplace, the agent skill for that front-end work is called `apps-ui-kit`.